Claude can speed up the discovery of a user's unknowns, according to the author of "A field guide to Claude Fable 5" (July 6, 2026), who uses "unknowns" for gaps between the prompt and the actual work. Writing about Claude Fable 5, the author gives three reasons: it searches a codebase and the internet extremely quickly, it knows much more about the average topic than the user, and it iterates from failure faster. The most important part, the author says, is giving Claude context about your starting point and letting it work as a thought partner.